**Q: The litigation-legal setup already asked my role. What's the extra question about where I practice for?**

That is the practice-setting question, and it refines the escalation and supervision language in your practice profile. The `/cold-start-interview` skill in anthropics/claude-for-legal asks "Which best describes where you're practicing?" and lists nine options:

1. Solo practitioner
2. Small firm (2–10)
3. Midsize firm
4. Large firm / Am Law
5. In-house (company legal department)
6. Government
7. Legal aid
8. Clinic
9. Other

If you choose Other, the skill has Claude ask for a one-sentence description and then pick the closest branch.